Benedict keeps several background sessions of Claude Code going at once, covering test fixes, a dependency bump, and a changelog. He flips between them every few minutes to see which one is stuck or finished.

Two types of the `Notification` hook do that watching. `agent_needs_input` fires when a background session starts waiting on his input while agent view is open in a terminal. `agent_completed` fires when a background session finishes or fails, and it too depends on agent view: it fires only while that view is open in a terminal. Benedict should leave the view open if he wants these alerts.

His `agent_needs_input` handler will also run in two other cases, each after about six seconds without typing in a terminal session. One is an agent team teammate's terminal setup question, which requires Claude Code v2.1.248 or later. The other is auto mode's notice about classifier request charges.